Agents that use MCP tools in Claude Managed Agents can stop and wait for approval on those calls too, and the events announcing them do not come through the agent tool-use check. A Java stream loop has to handle them separately: read the call, look for the `ASK` permission, and send a confirmation carrying its `id()`. The Anthropic Java SDK (beta namespace) names that check `isAgentMcpToolUse()`. This example denies the paused call.

```java
if (event.isAgentMcpToolUse()) {
    var call = event.asAgentMcpToolUse();
    if (call.evaluatedPermission().equals(Optional.of(BetaManagedAgentsAgentEvaluatedPermission.ASK))) {
        client.beta().sessions().events().send(session.id(), EventSendParams.builder()
            .addEvent(BetaManagedAgentsUserToolConfirmationEventParams.builder()
                .toolUseId(call.id())
                .result(BetaManagedAgentsUserToolConfirmationEventParams.Result.DENY)
                .build())
            .build());
    }
}
```